`BetaManagedAgentsAgentToolset20260401Params` builds the agent toolset for Claude Managed Agents (beta) in the Anthropic Rust SDK. After `::new()`, the `.default_config(...)` method sets defaults for the toolset and `.add_config(...)` supplies settings for an individual tool. Calling `.add_tool(toolset)` on `AgentCreateParams` attaches the result to an agent.

```rust
let toolset = BetaManagedAgentsAgentToolset20260401Params::new()
    .default_config(
        BetaManagedAgentsAgentToolsetDefaultConfigParams::new()
            .permission_policy(BetaManagedAgentsPermissionPolicy::auto()),
    )
    .add_config(BetaManagedAgentsWebFetchToolConfigParams::new().enabled(false));
```